**Q: If I start a sandboxed command while `srt-win profile grant` is still going, will it just queue up until the grant finishes?**

It won't. While a profile grant or a `srt-win profile forget` runs, Anthropic Sandbox Runtime (srt) on Windows makes any session or command that tries to start fail with `profile_operation_in_progress` rather than wait it out. Such an operation takes from half a minute to many minutes on a large profile. How fast the failure comes depends on where the start is blocked: at once where it asks for the grant's status, and after about three seconds where it waits for the lock.